**New to Mintlify here. If I need a page written, can I just tell it what I want?**

You can. Mintlify's Claude Marketplace listing calls this docs drafting: you describe what you need, and Mintlify's agent, which is powered by Claude, does the writing. The agent can write pages or edit them, and it works in your team's style. When the draft is done, the agent opens a pull request for review, so the new or revised page arrives as a proposed change that your team can check.